Sixteen tools appear on one business-context plugin's Claude marketplace listing. Four have names beginning with "ask": `ask_a_research_question`, `ask_a_single_question`, `ask_an_agent` and `ask_questions`. Three others mention questions in their names: `check_question_status`, `get_questions_data` and `stop_question`. Two refer to a semantic layer, namely `get_semantic_layer_entities` and `search_semantic_layer`. The remaining seven are `contextualize`, `create_share_link`, `data_collection_strategy`, `list_agents`, `logout`, `run_sql_query` and `wait_for_completion`. All 16 belong to Jedify, the plugin that connects an organization's metrics, entities, business rules, terminology and source systems into a Context Graph.